**I pass `limit=20` when listing Message Batches with the Anthropic Python SDK. Do I have to write my own paging loop to see more than 20?**

You don't. List methods in the Claude API return results in pages, but an ordinary `for` loop over the list call makes the Python SDK fetch additional pages as they are needed. The loop covers items from every page:

```python
from anthropic import Anthropic

client = Anthropic()

batches = []
for batch in client.messages.batches.list(limit=20):
    batches.append(batch)
```

With the async client, `AsyncAnthropic`, write `async for` inside an async function:

```python
from anthropic import AsyncAnthropic

client = AsyncAnthropic()

async def main() -> None:
    async for batch in client.messages.batches.list(limit=20):
        print(batch.id)
```